`next_page` and `page` drive the forward-only pagination of the Compliance API local session list for Claude Enterprise. Send a response's `next_page` value as the `page` query parameter, and finish once `next_page` is `null`; no `has_more` field is returned. Results run newest first by `created_at`, with ties settled in a fixed server-side order, and `limit` caps each response (default 100, max 500).

```bash
curl --fail-with-body -sS -G \
  "https://api.anthropic.com/v1/compliance/apps/sessions/local" \
  -H "x-api-key: $ANTHROPIC_COMPLIANCE_ACCESS_KEY" \
  -H "anthropic-version: 2026-10-21" \
  --data-urlencode "page=page_AAEfQx7mPdLkq9Rt2VwHbZk"
```